`webhook_endpoint_id` identifies one endpoint in paths such as `GET /v1/organizations/webhooks/{webhook_endpoint_id}`, part of organization webhooks (Claude API, beta). If the ID doesn't match an endpoint in your organization, the request returns a `404`. The same status can reflect the organization itself. Requests return a `404` when Anthropic hasn't turned on organization webhooks for the organization, and when the organization has HIPAA readiness enabled.